# Decision guide: does this Binder Gauntlet descriptor need a structure?

Binder Gauntlet, in Anthropic's `anthropics/life-sciences` repository, reads de novo miniprotein designs against developability descriptors of public reference proteins. Those descriptors were computed with Biopython from the sequence and, where one exists, from a structure. What you have in hand decides which ones you can reproduce.

**If you have only a sequence,** run the `binder-gauntlet` skill's `scripts/sequence_profile.py`, which reproduces every sequence column. Sequence hydrophobicity belongs here: GRAVY (mean Kyte–Doolittle hydropathy), the longest A/F/I/L/M/V/W/Y run, the highest mean hydropathy over any 7-residue window, the count of such windows with mean ≥ 1.5, and the aromatic fraction (F, W, Y). So do the plain chemical-liability counts: Asn-Gly, Asn-Ser, Asp-Gly, Asp-Ser, Asp-Pro, N-X-S/T sequons, N-terminal Gln, their total, and the cysteine count.

**If the question concerns surface,** add a solvent-accessibility library and a model of the complex. The back-tests used the Shrake–Rupley method, a 1.4 Å probe and protein heavy atoms only. Surface descriptors include the share of unbound surface carried by F/I/L/M/V/W/Y (alanine is left out on purpose) and the largest hydrophobic surface region of the unbound binder. Exposed Asn-Gly, Asn-Ser, Asp-Gly and Asp-Ser sites, exposed Met and Trp, and cysteines unpaired in the structure also depend on a structure.

**If the question concerns the interface,** the partner chain must be in the model. That applies to the largest hydrophobic region with interface residues removed, the hydrophobic share of the surface left exposed in the complex, and the liability sites, Met and Trp that sit in the interface.